`messages` receives a response from Claude only after every call in that response has a result, in Anthropic's example Python async tool loop for the Claude Messages API. This matters during a hold, when the loop delays its answer to the `wait` tool until slow work finishes. An error at that moment can't leave a call unanswered, because the response hasn't been stored yet. For the same reason, a held wait call is absent from `messages` when this loop stops, and it needs no answer.